When a link to an important file such as `reference/guide.md` goes unfollowed while Claude works with an Agent Skill, the link might need more explicit wording or a more prominent position. Skill authors call this a missed connection. A related observation concerns sequence: Claude does open the files, but in an order that surprises the author. The possible explanation there is that the Skill's organization is not as intuitive as it seemed, and the signal is known as an unexpected exploration path.